**Q: How much data does the GleanMark plugin actually cover? I assumed it was only the trademark filings, with nothing from the appeal board.**

The coverage is wider than filings alone. According to its listing in the Claude marketplace, GleanMark gives Claude live access to the U.S. trademark record, and that record has three parts. The first is more than 14 million filings at the USPTO, the United States Patent and Trademark Office. The second is proceedings before the TTAB, the Trademark Trial and Appeal Board. The third is the Board's opinions. So the appeal board material you expected to be missing is included, both the proceedings and the opinions. The listing describes the access as live and names the U.S. record as its scope.